**Why a cited answer arrives in pieces**

After citations are turned on in the Claude API, an answer such as "Yes. You can return an opened blender within 15 days." comes back as multiple text blocks. The opening word and the final period each stand in a block with no quote attached, shown here in Python:

```python
{"type": "text", "text": "Yes. "}
{"type": "text", "text": "."}
```

The block between them, "You can return an opened blender within 15 days", relies on the returns policy that the app sent. Only that block carries the extra `citations` list, which holds the quote and its location.